"Show your status in the menu bar" is a setting in Claude Duet for Mac, under Settings > General, that displays a short status like "In a call" only in the user's own menu bar. It is off by default, and "Show Claude Duet in the menu bar" must be turned on first. To produce the status, the app checks when the user last typed, clicked, or scrolled; the app in front; other apps' microphone use and calls; screen mirroring, screen lock, sleep, the screen saver, and user switching; and connected displays, power, and time zone.